**Outcomes in Claude Managed Agents**

Outcomes is the Claude Managed Agents feature that lets an agent verify its own work through a grade-and-revise loop. It involves `user.define_outcome` and the `span.outcome_evaluation_*` events. The Claude Cookbook recipe "Outcomes: agents that verify their own work" (May 2026) demonstrates it: a writer drafts a cited research brief, a stateless grader fetches every URL and checks every quote against a rubric, and the feedback drives revisions until the brief passes. The recipe also covers how to write a rubric the grader can act on.